A single entry counted in CCUs on an Azure bill, with no per-token lines beside it, is normal for a company that uses Claude through Azure. CCU means Claude Consumption Unit, a measure used only for marketplace invoicing, and the entry comes from Claude in Microsoft Foundry. The tool that shows those units, in aggregated form, is Azure Cost Management.